**Some of my own Go structs and function parameters are declared with a Managed Agents enum type that Anthropic's Go SDK v2 deleted. What type do I declare them as now?**

Give them the type that the SDK field itself now has. In Go SDK v2, for Claude API version 2026-10-21, a required field that can hold only one value uses a type from the `shared/constant` package in place of its old single-member enum. One example is `constant.AgentMessage`. The rule covers any variable, field, or parameter of yours that named a removed type.

When you need the value that such a type stands for, call `constant.ValueOf` with the type:

```go
value := constant.ValueOf[constant.AgentMessage]()
```

Most of the affected fields are the `Type` of a struct under `client.Beta`.